Step 4 of the competitive-analysis skill in Anthropic's anthropics/financial-services repository is competitor mapping, which groups competitors by whichever of four lenses fits. Business model splits them into platform, vertical and horizontal. Segment uses enterprise, SMB (small and medium business) and consumer. Posture uses direct, adjacent and emerging. Origin uses incumbent, disruptor and new entrant. If the user hasn't picked a lens, the skill calls this a good decision for `ask_user_question`, the tool that puts questions to the user.